**Briefing: code review on the Claude Code team**

*The question.* Anthropic's article "How the Claude Code team does code review" opens with this problem: "How do you review code at the volume agents produce it?"

*The process.* In that article the Claude Code team shares a review process that runs from Claude verifying its own work to risk-tiered human approval, in which human sign-off is arranged in tiers by risk. A checklist for adopting the process comes with it.

*The reported results.* Anthropic's December 8, 2026 article is titled "Our PRs doubled every 45 days. Here's how code review kept up." A PR, or pull request, is a proposed code change submitted for review. The article described how Anthropic decides which changes need a human reviewer. Anthropic reported two figures, both measured across the Claude Code CLI (the command-line interface) and the Claude apps:

- Reverts, which are changes undone after landing, fell by about two thirds.
- The number of changes landed was more than seven times as high.

These numbers are Anthropic's own report about those two product areas.

*The organizational background.* Earlier in the year, Fiona Fung, Director of Engineering for Claude Code and Claude Cowork, spoke at Code w/ Claude SF 2026. The talk explained how the team's structure and processes changed after agentic coding became its default way of working. Anthropic wrote up the talk on June 3, 2026 as "Running an AI-native engineering org."